**Direct answer or working session**

A request that calls for investigation, the use of tools, or an extended back-and-forth gets different handling from one that can be answered right away. When someone tags `@Claude` in a channel with the larger kind of request, Claude Tag opens a working session in the thread beneath the message. Otherwise it simply posts its answer in that thread. Either way, the place to look for the response is the thread under the tagged message.